**Rule of thumb wanted: when does an instruction belong in a prompt, and when should I make it a skill?**

Ask whether you'd have to say it again next time. In Claude Managed Agents (beta), a prompt is a conversation-level instruction suited to a one-off task. A skill is a reusable, filesystem-based resource that loads on demand, so the same guidance doesn't have to be supplied across many conversations.

"Rename these twelve files by date" is a single job, so write it as a prompt. "Here is how we structure every release note" applies to each future release, so package it as a skill. You can attach that skill through the agent's `skills` array or load it from a GitHub repository mounted on the session.